**What a validated `changes.json` guards against**

In an Agent Skill that fills PDF forms, `changes.json` holds the planned edits and is validated before any of them are applied. It addresses four mistakes that Claude might make when updating many fields with no validation, for instance 50 fields drawn from a spreadsheet:

- referencing fields that do not exist
- creating conflicting values
- missing required fields
- applying updates incorrectly

The file is an intermediate step added to the form-filling workflow, between analyzing the form and executing the changes.